The base image for a database-migration agent, which runs Claude Code, was inherited from an internal tools team. It still exports the company's API key and configures a helper that fetches keys. The developer has added a profile for each client's own credential and assumes the profile wins.

That assumption is unsafe. With Linked billing in Claude Platform OAuth, a Beta Service, a sandbox reads the customer's OAuth access token through a `user_oauth` profile, and any other credential present can take precedence over that profile. All of them need to go. They include the `ANTHROPIC_API_KEY` and `ANTHROPIC_AUTH_TOKEN` environment variables, Claude Code's `CLAUDE_CODE_OAUTH_TOKEN` environment variable, and Claude Code's `apiKeyHelper` setting.

```bash
unset ANTHROPIC_API_KEY ANTHROPIC_AUTH_TOKEN CLAUDE_CODE_OAUTH_TOKEN
```

Because `apiKeyHelper` is a setting rather than a variable, the developer removes it separately.